**Limits on a fallback credit token**

`stop_details.fallback_credit_token` is the token that a Claude API refusal can return under the fallback credit beta, for use on a retry with another model. It has three limits.

| Limit | Value | At the limit |
| --- | --- | --- |
| Lifetime | 5 minutes from the refusal | 400 error, or `expired` |
| Scope | The organization and workspace that got the refusal | 400 error, or `wrong_organization` or `wrong_workspace` |
| Uses | Any number within the lifetime, or 1 if from a message thread | 400 error, or `expired` |